"Scheduling, without the back and forth" is how Badger Maps sums up one of its AI features for field sales reps. The idea, according to the company's Badger Maps (Standard) entry in the Claude marketplace, is that prospects in the areas a rep will visit receive targeted email blasts ahead of the trip, based on Badger AI's analysis of the rep's routes, and meetings get arranged around what is already scheduled. The feature's name is Automated Scheduling Emails.